"Write your first skill" is a step in Anthropic's workshop "Claude Code, Level 1: From Ticket to Pull Request". Anthropic frames a skill as the way to capture what you repeat. In this step, attendees write a skill that teaches Claude Code their team's pull request format, and they then use that same skill to open the pull request.